# Before and after: a client factory that used removed `anthropic` type names

Many projects keep one function that builds the `Anthropic` client. On `anthropic` Python SDK 0.x, its signature often borrowed type names that the SDK re-exported:

```python
# 0.x
from anthropic import ProxiesTypes, Transport

def make_client(transport: Transport, proxy: ProxiesTypes):
    ...
```

SDK 1.x runs on `httpx2`, the maintained fork of `httpx`, and has dropped both names. The replacement types come from `httpx2` directly:

```python
# 1.x
import httpx2
from anthropic import Anthropic, DefaultHttpxClient

def make_client(transport: httpx2.BaseTransport, proxy: str) -> Anthropic:
    return Anthropic(
        http_client=DefaultHttpxClient(proxy=proxy, transport=transport),
    )
```

`anthropic.Transport` maps to `httpx2.BaseTransport`. Its async counterpart, `AsyncTransport` from `anthropic._types`, maps to `httpx2.AsyncBaseTransport`. For proxies, `anthropic.ProxiesTypes` and `anthropic._types.ProxiesDict` give way to `httpx2.Proxy` or a plain URL string; this factory uses a string such as `"http://proxy.example"`.

The callers come next, because the transport they pass in must be an `httpx2` object. An application has two ways to arrange that:

- **Edit imports** wherever an SDK-bound object is constructed.
- **Alias once.** `httpx2.alias_httpx()` makes `httpx` and `httpcore` resolve to `httpx2` and `httpcore2` across the process, so callers that write `import httpx` need no change. It has to run before either old name is imported.

Prefer the alias when the application's own `httpx` code and the SDK have clients, transports or exception types in common, or when tracing, APM or mocking tools patch `httpx`. If the factory ships inside a library, the alias is off the table: a library does not call it on its import path for its users, and it edits imports.

The alias affects only `httpx` and `httpcore`. The four deleted `anthropic` names need rewriting on either route.